# Planning questions before switching to Claude Haiku 5.5

**Which code do these migration steps apply to?**
They apply to code that calls the Messages API. The usual starting point is Claude Haiku 4.5. Code written for Claude Haiku 3.5 or Claude Haiku 3 follows the same steps and needs a further set of changes on top. An agent built on Claude Managed Agents is moved differently, through the separate steps for moving an agent to a new model.

**What string goes in the `model` field on the Claude API?**
Use `claude-haiku-5-5`. It takes the place of either `claude-haiku-4-5-20251001` or `claude-haiku-4-5`. There is no dated variant to pin and no separate alias, because `claude-haiku-5-5` is itself a fixed ID.

**Can last quarter's token budget be reused?**
No. Three things change consumption on Claude Haiku 5.5. Identical text produces approximately 30 percent more tokens than on Claude Haiku 4.5, with the exact increase depending on the content. A request with no `thinking` field runs with adaptive thinking. Large images count as more visual tokens, which raises cost. Count the prompts again with `model` set to `claude-haiku-5-5`, then revisit each `max_tokens` limit and each cost estimate. A `max_tokens` value tuned for Claude Haiku 4.5 might cut off equivalent output.

**Does a Priority Tier commitment carry over?**
Claude Haiku 5.5 does not support Priority Tier. An organization that holds a Priority Tier commitment on Claude Haiku 4.5 has to plan capacity for the new model separately.